**`--model` in the Claude Code GitHub Action**

`--model` chooses which model Claude Code uses during a run of the Claude Code GitHub Action. Pass it inside the `claude_args` input with a model name such as `claude-sonnet-5`. If you leave it out, Claude Code falls back to the default model for your account type and for the Claude Code version that the action installs. That installed version can be older than the latest release.

```yaml
claude_args: "--model claude-sonnet-5"
```